**My setup script should check which secret stores already exist in Claude Managed Agents and make a new one when ours is missing. What do I call?**

Those secret stores are called vaults, and both operations share the path `/v1/vaults`. The HTTP method decides which one runs:

```
GET  /v1/vaults    ListVaults
POST /v1/vaults    CreateVault
```

Have the script call ListVaults first, look through the result, and call CreateVault if yours isn't there. A vault is a container for credentials that Anthropic manages on your behalf, and the individual secrets are added through the endpoints under `/v1/vaults/{vault_id}/credentials`. Every request needs `anthropic-version`, an API key, and the beta header `anthropic-beta: managed-agents-2026-04-01`.